# Worked example: one question through the Claude and MongoDB RAG chatbot

This example follows the sample run in the Claude Cookbook's Python tutorial "How to build a RAG system using Claude and MongoDB" (March 6, 2024). The chatbot uses retrieval-augmented generation (RAG): it finds related tech news articles in MongoDB and hands them to Claude as context. The tutorial's code requests the `claude-opus-5-5` model.

**The call.** A single line triggers both retrieval and generation:

```python
query = "Give me the best tech stock to invest in and tell me why"
response, source_information = handle_user_query(query, collection)
```

**Retrieval.** The query is embedded with a VoyageAI model and matched against stored embeddings in a `$vectorSearch` aggregation stage. That stage sets `"numCandidates": 150` and `"limit": 5`, and exactly five articles appeared in `source_information`.

**Grounding.** The sample answer opened by saying it was "Based on the information provided in the article titles and descriptions". It picked Alibaba Group Holding Limited and tied the pick to one retrieved article by title, "Top 10 Technology Stocks to Buy in 2023 According to Ray Dalio".

**Role.** The request carries this system prompt, with the tutorial's original spelling:

```python
system="You are Venture Captital Tech Analyst with access to some tech company articles and information. You use the information you are given to provide advice."
```

The sample answer adopted that persona with the words "As a venture capital tech analyst". It gave three reasons in favor: a respected investor's endorsement, strong market position and growth potential. Three risks followed: regulation, competition and geopolitical tensions. At the end it cautioned that the information was "based on limited data points" and that other factors beyond the context can influence stock prices.